**Loops vs. dynamic workflows for long-running work: when does Boris Cherny use which?**

His rule depends on whether the steps are known. When Ramp's Austin Ray asked this on Office Hours, Boris Cherny, creator of Claude Code, said loops are for repetitive work and dynamic workflows are for dynamic work, where you don't know exactly what the steps are ahead of time. His example of a loop is babysitting his pull requests: it fixes CI and rebases them automatically. He turns to dynamic workflows, in which Claude orchestrates a group of subagents, for things like system optimization, where you don't necessarily know what the next optimization will be.